You moved the certificate authority (CA) from your first Docker Compose host to an added one, then stopped the old host of your Claude Enterprise MCP tunnel. Confirm now that the new first host really has the CA. Its old copy must go so that a new install can't use it again, while backups wait until no install uses that CA. Touching only the departing install, and spelling out the whole path to spare same-named directories, delete `data/`:

```bash
sudo rm -r /path/to/mcp-tunnel/data
```